**Q: How many hardcoded subagents are left after the StockPilot decomposition?**

None. The inventory agent in StockPilot, a Code with Claude 2026 workshop in anthropics/cwc-workshops, starts with 3 hardcoded subagents, and the workshop's measured decomposition ends with 0. A subagent, in the workshop's terms, is a separate agent with its own context window and its own goal. Delegation does not disappear in the decomposed version. It becomes a runtime decision, made while the agent is working instead of being fixed in advance.